**What are vault IDs for in Claude Managed Agents? My agent already lists its MCP servers, so I figured that was everything.**

The two pieces live in different places. The MCP servers are part of the agent object, which defines the agent's capabilities. Vault IDs are references to MCP credentials, and they belong to the session.

A Claude Managed Agents session carries three things: its resources (files, repos and memory stores, attached at startup), its vault IDs, and its conversation, the event stream going in and out. Set the vault IDs when you create the session, because `vault_ids` is create-only and an update request that sets it is rejected.